**New to MCP here. My understanding is stdio for something running on my machine and HTTP for something hosted. Is that about it?**

Yes, that matches the advice in the Node/TypeScript SDK v2 guide of the mcp-builder skill, in the anthropics/skills repository. The guide says to choose stdio for local tools that a host launches as a subprocess, and Streamable HTTP for remote services and multiple clients. The same server factory, a `createServer` function that returns an `McpServer`, works with either transport: `serveStdio(createServer)` serves it over stdin and stdout, while `createMcpHandler(createServer)` returns a handler for Streamable HTTP.